**Why a local MCP server is missing from a scheduled task's connectors**

The connectors list for a Claude Code cloud scheduled task shows integrations on your claude.ai account, so an MCP server saved only on your computer is absent. That is the situation for servers added locally in the CLI with `claude mcp add`. Adding the server at claude.ai/customize/connectors makes it a connector, and this is the required route when the task runs as threads in a project. A single-repository task that does not run that way may instead declare the server in a committed `.mcp.json` file. Scheduled tasks, formerly routines, are in research preview.